Priya sells kitchenware on Amazon and runs her own ads in the evenings. She wants help inside Claude with the whole job, from choosing what to target to reading the results. The Claude marketplace on claude.com lists a plugin for this work, Amazon Ads Optimizer – Automations.app, which bundles 12 Amazon Ads skills.

According to its listing, those skills cover Sponsored Products, Sponsored Brands and display ads, along with keyword and ASIN targeting (an ASIN is Amazon's product identifier). They also cover bids, budgets, reporting and two efficiency measures, ACoS (advertising cost of sales) and ROAS (return on ad spend). Priya gets the plugin through the "Add to Claude" link on its marketplace page. Included skills such as `amazon-ads-account-audit` and `amazon-ads-budget-pacing` each handle one part of the work.